Samuel inherited a school district's Claude Desktop profile from a predecessor. It contains a line that appears to do nothing whatever value he gives it, and another line for a feature that he has never seen on other installs. He wants to know what to keep.

The labels under each key in the configuration reference for Claude Desktop on third-party (3P) deployments separate the two cases. "Deprecated" means that on third-party deployments Claude Desktop no longer reads the key and ignores any value set for it. Changing the value cannot help, and the key should be removed from the configuration. "Beta" means that the feature the key configures is in beta.

Samuel looks up both keys. The inert line is labeled Deprecated, so he deletes it. The unfamiliar one is labeled Beta, so he decides whether the district wants a feature that is still in beta.